An unbucketed failure, one that fits none of artifact gap, grader disagreement, harness / infra, structural, or variance, is itself informative when hill-climbing a Claude-powered app against a fixed eval. It suggests that the artifact being tuned may not be the bottleneck for that slice of cases. Changing the target is the option to raise, and the failure should not be forced into one of the five root-cause buckets.